Mukund Jha, CEO and co-founder of Emergent, said the bigger challenge in adopting Claude was learning to trust it. In Anthropic's case study he explained: "We kept wanting to constrain Claude, add guardrails, limit its capabilities. Then we realized: Claude performs better with more freedom, not less." Emergent's team then gave Claude full access to virtual machines. The study does not identify the Claude version involved.